Last week Viktor, a backend developer, installed a plugin from the Claude Code command line. Today he started a Cowork task and found no sign of it, although a plugin he had added in claude.ai loaded as expected.

The difference lies in where each one was installed. A plugin is an installable package of skills, MCP connectors, commands, and agents. One added in claude.ai or the Claude desktop app is saved to the user's Claude account, and a plugin on the account also loads in that user's Cowork tasks. Plugins installed from the Claude Code command line aren't added to the account.

To put a plugin on his account, Viktor adds it in claude.ai or the desktop app from **Customize** in the sidebar, or **Plugins** if the sidebar shows that. Claude Code picks up account plugins when he signs in with the same account.